**Includes and namespace for a Zoom auth listener on Windows**

Four headers come before the authentication listener class in the partner-built Zoom plugin's Windows Meeting SDK template. After `#pragma once`, the order is `<windows.h>` first, `<cstdint>` second, the SDK's `<auth_service_interface.h>` third and `<iostream>` last. The line `using namespace ZOOM_SDK_NAMESPACE;` sits between those includes and the definition `class AuthServiceEventListener : public IAuthServiceEvent`. This preamble opens the file that the guide, kept in `anthropics/knowledge-work-plugins`, names `AuthServiceEventListener.h`.